The **Issuer** value, entered under **Tunnel OAuth configuration** (the Claude Enterprise connector setting that stores OAuth URLs for an MCP server reached through an MCP tunnel), identifies the authorization server. Enter the `https://` issuer identifier that appears in the server's metadata and in its tokens, for example `https://sso.example.corp:8443`. An internal address is acceptable here. Claude checks against this value for validation and doesn't connect to it.